CiteLLM is a plugin made by Superdocs and listed in the Claude marketplace, where it carries the "Anthropic verified" label. According to its listing, the plugin provides answers drawn from a user's PDFs. Each answer is cited to the exact passage it rests on, and that passage is highlighted in an interactive viewer.